# Decision guide: matching a card charge to the right Claude document

A charge from Anthropic on your statement can be traced with a few questions. This guide is for Claude Pro, Max, and Ultra plans purchased on the web.

**Where do I start?** Open **Settings > Billing** at claude.ai/settings/billing, find the **Invoices** section, and click "View" next to the invoice you want to check.

**Which figure should equal the charge?** Compare your statement with "Amount due." That figure is the invoice total minus any applied balance, and it is the amount your payment method was charged. The invoice total can be higher when an applied balance is present.

**Is there an "Applied balance" line?** If so, an existing credit on your account covered part or all of the invoice. Read it as neither an additional charge nor a discount.

**Does the amount differ from the plan price?** Check for the two most common explanations, each shown on a separate invoice line. One is a plan change made mid-cycle, which is billed at a prorated amount. The other is a credit or applied balance that brought the amount due down.

**Is there a second charge in the same month?** If you have usage credits enabled, it may be a usage credit purchase. Those are charged separately from the subscription and come with their own receipts, whether you added the credits yourself, bought a usage bundle, or had auto-reload add them automatically.